"MISSING" is the placeholder string that a Java developer on a wedding seating planner invented to tell a field that never arrived from a field that arrived as null. With ordinary Java fields, both cases collapse into the same `null`.

The Anthropic Java SDK handles that distinction in its own types. It represents fields as `JsonField<T>`, a wrapper around the value, in place of a plain `T`. Three things follow from the wrapper:

1. An absent value and an explicitly null value can be represented as different states.
2. The Claude API response is validated lazily against the expected shape.
3. Undocumented API functionality can be used.

The first item is the problem that the placeholder string was patching, so the SDK's objects need no such trick. The other two explain why the wrapper appears on fields where null never seemed to be a concern.